An `environment_variable` vault credential gives a Claude Managed Agents agent a way to reach Sentry from the sandbox without MCP. It works because Sentry's REST API accepts `Bearer` for org auth tokens, and it requires `sentry.io` to be in the environment's `allowed_hosts`. An agent set up like this has no MCP tools, so Seer, Sentry's root cause analysis, is unavailable to it. An earlier revision of the Sentry triage quickstart in anthropics/claude-quickstarts shows the pattern:

```bash
git show 97c825e:managed-agents/sentry/README.md
```